An administrator at a publishing company finds a Claude API key that nobody claims. She wants to switch it off, but she needs a way back in case a forgotten service turns out to depend on it.

Deactivation through the Admin API gives her that. With the Python SDK (`anthropic>=1.1.0`) and an admin credential, she sets the key's status:

```python
key = client.beta.organization.api_keys.update(key.id, status="inactive")

# To turn it back on:
key = client.beta.organization.api_keys.update(key.id, status="active")
```

Here `key` is an object from `client.beta.organization.api_keys.list()`. Deactivating is reversible, because `status="active"` restores the key. Archiving, which the Admin API also supports, can't be undone, so it is the wrong choice while she is unsure. She should still expect an immediate effect: requests made with a deactivated key start failing right away.